**Isn't breaking type annotations in a minor release a SemVer violation? I assumed the Anthropic Python SDK would save that for a major version.**

That assumption doesn't hold for this package. The Anthropic Python SDK (`anthropic`) generally sticks to SemVer, the major/minor/patch versioning convention, but it has a stated exception for type-only changes. When a backward-incompatible change touches nothing except static types, meaning the annotations that a type checker reads before the program runs, the SDK may release it in a minor version.

The condition is that runtime behavior isn't broken. Your calls to the Claude API keep executing as they did, while your type-checking step may report new errors in code you haven't edited. Fixing those errors means adjusting your code to the updated types.